Removing an agent outright isn't possible in Claude Managed Agents, because agents (the stored, versioned configurations that sessions reference) have no delete call. The operation that retires one is a permanent archive, sent as `POST /v1/agents/{id}/archive`. Four other operations complete the set. Changing an existing agent goes through `POST /v1/agents/{id}`, and reading it uses `GET` on that same path. Seeing all agents is `GET /v1/agents`, while defining a new one is `POST /v1/agents`.